**Listing the contents of a cache entry after one tool call**

Claude, with thinking enabled, reasons about a stock-level question and asks to run an inventory tool. The application's second Claude API call sends back the question, that first thinking block, the `tool_use` block (Claude's tool request) and the tool's output. Claude replies with more thinking and a text answer. Prompt caching keeps the four items that were sent and omits the new thinking and text, because only request content is cached, never the response to it. This split results from placing the cache breakpoint on the first `tool_result`.